Christopher Minge joined Vulcan Technologies as CTO after co-founders Tanner Jones and Aleksander Mekhanik had built the company's first prototype. He had previously worked at Google on Gemini and Waymo. His hiring made the regulatory-analysis startup a team of three, and Anthropic's November 2025 article on YC startups reports that the trio's velocity multiplied again once Claude Code launched.